Directory submission for a plugin made with Create with Claude, in claude.ai or the Claude desktop app, has three steps:

1. Ask Claude, in the conversation that produced the plugin, to give it to you as a folder.
2. Check the manifest (`plugin.json`) and the README.
3. Push the folder to a public GitHub repository and submit it.

Anthropic's directory reads plugins from GitHub, which is why the sequence moves the plugin off your account and into a repository before the submission itself.